**Runbook: checking the coverage of a `cost_code` tag**

Use these steps when an organization reports Claude spend by a tag named `cost_code` and wants to know what the tag captures. They rely on the beta reports by project and project tag in Claude's usage and cost analytics API (header `analytics-usage-cost-2026-08-24`).

**Step 1: See whether members can tag chats and sessions.** Call List Project Tag Keys with an Enterprise Admin API key that has the `read:project_tags` scope. If the tag's `allow_on_chats_and_sessions` is `true` (`allowOnChatsAndSessions` in Java and PHP, `AllowOnChatsAndSessions` in C# and Go), members can add it to chats and sessions.

**Step 2: Include those tags in the report.** Write `claude_apps` where a project tag request has `claude_project`. In a URL, group with `group_by[]=tags.claude_apps[cost_code]` or filter with `tags[claude_apps][cost_code][]=CC-4410`. In cURL, add `-g` so that the brackets are sent as written. An SDK or the `ant` CLI takes the filter through `tags` (`--tags` in the CLI, `Tags` in C# and Go), shaped like this in JSON:

```json
{"claude_apps": {"cost_code": ["CC-4410"]}}
```

Java and PHP name the nesting level `claudeApps`, and C# and Go name it `ClaudeApps`. A filter places both key and value in the URL, where request logs can record them. Grouping by the tag puts only the key there.

**Step 3: Find project usage with no value.** An empty entry selects it: `tags[claude_project][cost_code][]=`.

**Step 4: Look for upgraded projects in that result.** Upgrading a classic project (ID prefix `claude_proj_`) creates a project with a `chan_` ID. If the upgrade didn't copy tags, `chan_` usage from before a tag is set on that ID has no tag value. If it did copy them, both IDs report under the same value until someone changes a tag on one of them.